**What's Step 0 in subpoena-triage?**

Step 0 is rule research, and it comes before any analysis of the subpoena. In the subpoena-triage skill from anthropics/claude-for-legal, Claude is told to research the rule of civil procedure that applies in the forum (FRCP 45 for federal, the state equivalent otherwise) and for the subpoena type, whether trial, deposition or document production. From that research it must identify four things: place-of-compliance limits, objection deadlines, privilege-log requirements and who bears costs. Citations need pinpoint references. Claude must also verify that the rule is current, because, as the skill notes, rules and local variants change.